**Q: Biomedical datasets are huge. How did the amount of material Claude could read at once matter to the Biomni project?**

Anthropic's case study on Biomni, the Stanford biomedical research agent, says Claude's 200,000-token context window proved essential for the massive scale of biomedical data. A context window is the amount of input, measured in tokens, that a model can work with at one time. According to the case study, other models truncated information and lost critical details, while Claude processed entire genomic analyses, multi-gigabyte datasets and thousand-page studies without missing crucial connections. The 200,000-token figure describes the Claude model that the Biomni team chose, whose version the case study leaves unnamed. This capacity was the second of three factors behind the team's choice.